**After I delete an organization webhook endpoint with the Claude API, what object do I get back? I'd like to log which one was removed.**

The beta Delete Organization Webhook Endpoint method (`DELETE /v1/organizations/webhooks/{webhook_endpoint_id}`, sent with `anthropic-beta: webhooks-2026-10-07`) returns a `BetaDeletedOrganizationWebhookEndpoint` object, which represents the deleted endpoint.

For your log, read `webhook_endpoint_id`, a string with the ID of the webhook endpoint that was deleted. The object's `type` field never varies: it is always `webhook_endpoint_deleted`. You will also see an `id` field with the same value as `webhook_endpoint_id`, but `id` is deprecated, so don't build the log on it.